**Q: We have "User prompts" saved org-wide for Cowork monitoring, but one team's devices leave `userPrompts` out of their `otlpContentCapture` key. That keeps their cloud session prompts out of the collector, doesn't it?**

Not dependably. When your saved **Content capture** selection includes a kind of content, don't rely on the device key alone to hold it back from a Cowork session that runs in the cloud. A cloud session started from Claude Desktop follows the key only when the app sends the key's list at session start, and cloud sessions started on the web or in the mobile app follow only the checkboxes.

To keep that content out of OpenTelemetry events from the cloud, save a selection in **Organization settings > Data and privacy** that leaves it out.